**`totalCount` in the Linear GraphQL API**

`totalCount` is missing from every connection type (the paginated list fields) in the Linear GraphQL API. According to the linear-api skill's reference in anthropics/claude-tag-plugins, connections expose only `edges`, `nodes` and `pageInfo`, so a count has to be produced by paginating and counting `nodes`. Three search payloads are the exception and do return `totalCount`: `searchIssues`, `searchProjects` and `searchDocuments`.

```graphql
searchIssues(term: "crash", first: 50) { totalCount }
```